**I assumed the Phished connector for Claude would have a single tool for removing a recipient, one delete per kind of item. Is there just the one?**

There are two. The Phished connector for Claude lists both delete-recipient and delete-recipient-by-email as tools for removing a recipient from a Phished tenant. As its name indicates, the second one identifies the recipient by email. The two sit in the same tool list on Phished's page in the Claude Marketplace as create-recipient, the tool that adds a recipient. Administrators are handled by separate tools in that list, create-administrator and delete-administrator.